# How to export traces, metrics and log events from the Claude Agent SDK in Python

This procedure sends all three OpenTelemetry signals from a Python agent to a collector over OTLP, the OpenTelemetry Protocol.

1. Set `CLAUDE_CODE_ENABLE_TELEMETRY` to `"1"`. Export needs this variable plus at least one exporter.
2. Choose an exporter for each signal you want. The signals are independent, so any exporter line can be dropped as long as one remains.
3. Add `CLAUDE_CODE_ENHANCED_TELEMETRY_BETA` if you want traces. Traces are in beta and need it alongside `OTEL_TRACES_EXPORTER`; they contain spans for each interaction, model request, tool call and hook.
4. Give the OTLP protocol, endpoint and headers.
5. Pass the dictionary through `ClaudeAgentOptions.env`.

```python
import asyncio
from claude_agent_sdk import query, ClaudeAgentOptions

OTEL_ENV = {
    "CLAUDE_CODE_ENABLE_TELEMETRY": "1",
    "CLAUDE_CODE_ENHANCED_TELEMETRY_BETA": "1",
    "OTEL_TRACES_EXPORTER": "otlp",
    "OTEL_METRICS_EXPORTER": "otlp",
    "OTEL_LOGS_EXPORTER": "otlp",
    "OTEL_EXPORTER_OTLP_PROTOCOL": "http/protobuf",
    "OTEL_EXPORTER_OTLP_ENDPOINT": "https://collector.example.com:4318",
    "OTEL_EXPORTER_OTLP_HEADERS": "Authorization=Bearer your-token",
}


async def main():
    options = ClaudeAgentOptions(env=OTEL_ENV)
    async for message in query(
        prompt="List the files in this directory", options=options
    ):
        print(message)


asyncio.run(main())
```

The dictionary holds only telemetry variables. That is enough in Python, where `env` is merged on top of the environment inherited from your application. The TypeScript SDK behaves differently: its `options.env` replaces the inherited environment entirely.

While the loop consumes the response stream, the Claude Code CLI that the SDK runs as a child process exports spans, metrics and events to `collector.example.com`.

A clean run does not prove that export worked. If the endpoint is unreachable or rejects the data, the agent still runs, the CLI discards the telemetry, and by default your application sees no error. Once the task completes, open the collector's logs and look for incoming spans, metrics and log events.